**How do I route Claude API requests through a proxy in Deno?**

*First Deno project! I have a proxy listening on port 8888 and can't tell where its address belongs.*

On Deno, the address goes into an HTTP client that you build first. Import the Anthropic TypeScript SDK from `npm:@anthropic-ai/sdk`, call `Deno.createHttpClient` with the proxy URL, and pass the result as `client` inside `fetchOptions`, the SDK option for custom `fetch` settings:

```typescript
import Anthropic from "npm:@anthropic-ai/sdk";

const httpClient = Deno.createHttpClient({ proxy: { url: "http://localhost:8888" } });
const client = new Anthropic({
  fetchOptions: {
    client: httpClient
  }
});
```

Notice that `proxy` here is an object with a `url` field, given to `Deno.createHttpClient`. Bun differs, taking a plain URL string in `fetchOptions.proxy`. The SDK supports Deno v1.28.0 or higher.